EFS for customers, the beta way to extend Enterprise Frontier Safeguards to the people you serve with Claude, matches three customer needs. The first is access to models that require 30-day data retention. The second is a choice over who holds the customer's safety data. The third concerns review: the customer wants the findings of safety monitoring examined by your team or its own team instead of Anthropic's. Your company needs Anthropic's approval before it can offer EFS.